**Q: Find Your Great connector: can Claude see what was said in meetings and messages, or just titles and dates?**

Claude can read the content itself if you grant the Work Activity scope. In the Find Your Great connector on the Claude marketplace, a scope is a category of data that you choose to grant on the consent screen, and Work Activity is one of six. It covers activities, projects, decisions and meetings, and it includes message content and meeting transcripts. Granting it therefore gives Claude read-only access to the text of messages and the transcripts of meetings that belong to your Find Your Great record.